**`SDKSessionInfo.summary` and `SDKSessionInfo.custom_title`**

`summary` and `custom_title` are the two title properties on `SDKSessionInfo`, the session metadata type that `list_sessions()` returns in the Python Agent SDK. `summary` is a `str` and serves as the display title: it holds the custom title, the most recent prompt, an auto-generated summary, or the first prompt. `custom_title` is a `str | None` and holds the title the user set, or the auto-generated title when the user has set none.

```python
from claude_agent_sdk import list_sessions

for session in list_sessions(limit=5):
    print(session.summary, "|", session.custom_title)
```